**Claude Tag: deployment and app identity**

Claude Tag runs on Anthropic's first-party service and isn't available through third-party deployments. Its identity in Slack is fixed as well. The Claude app's name, its @-handle, and its avatar can't be changed, because no per-workspace rename setting exists. An admin looking for either option in Claude Tag settings won't find one.